`GOPRIVATE` works together with `allowed_hosts` when a Claude Managed Agents (beta) sandbox on `limited` networking needs a Go module from another host. The module's host, such as `go.example.com`, goes into `allowed_hosts`, plus any second host that stores the code. Then, in each session and ahead of the fetch, the agent runs:

```bash
go env -w GOPRIVATE=go.example.com
```

Commas separate multiple hosts. Go no longer verifies these modules against `sum.golang.org`, so name only hosts you trust.